The Legora MCP server is the server described in the listing for the Legora plugin on the Claude marketplace. It supports two kinds of work: legal questions and jurisdiction-scoped research, meaning research limited to a particular jurisdiction. For this it draws on Legora's legal research capabilities, with a stated condition: the listing says those capabilities are used "where available."